**Q: Since my Managed Agents setup searches the web without extra work, I assumed a plain Claude Messages API call would too. It never searches. What am I missing?**

The two products start from different defaults. In Managed Agents, web search belongs to the agent toolset, and it's on by default once you add that toolset. That's why your agent searched without any further step.

The Messages API has no such default. Each request that should be able to search needs a `web_search` tool added to its `tools`. Three versions exist: `web_search_20250305` for basic search, `web_search_20260209`, which adds dynamic filtering (Claude filters results with code before they reach the context window), and `web_search_20260318`, which adds response inclusion control for agentic workflows. Add one of them to `tools` and the request gains web search.